`external_user_details` is a field of the `UserProfile` object that the Claude API returns from Create User Profile (`POST /v1/user_profiles`). It carries the platform's own statements about the end-user or company behind the profile, and Anthropic does not verify them. Each field stays `null` until the platform supplies a value, and all seven are always present:

```json
"external_user_details": {
  "account_status": "active",
  "country": "US",
  "email_hash": null,
  "entity_type": "business",
  "name_hash": null,
  "onboarded_at": "2024-11-02T08:15:00Z",
  "reference_id": "user_12345"
}
```

The object itself is absent under the legacy `user-profiles-2026-03-24` and `user-profiles-2026-08-18` beta headers.